**Selecting or attaching a bucket: delayed effect**

Selecting a customer-owned bucket in the Claude Console, or attaching it through the Admin API, changes where a workspace's Sealed Safety Data is stored under Enterprise Frontier Safeguards (EFS, in beta). The change doesn't take effect right away. Make it before the workspace carries traffic that you need stored in your bucket. For a workspace that had no safety data bucket, Sealed Safety Data might go to Anthropic-managed storage during the period before the attach takes effect.